When a theater box office's assistant gives a patron an odd answer about exchanging tickets, the developer searches the help articles by hand to guess which one Claude relied on. The articles are already in the prompt, but replies come back as plain paragraphs with no label.

A reply template from Anthropic's retrieval example solves this. Retrieval grounds Claude's responses in a fixed information set, and the template makes each answer name its entry. A `<response>` tag wraps two others: `<kb_entry>` for the knowledge base entry used and `<answer>` for the reply itself.

```text
When helping users, always check the knowledge base first. Respond in this format:

<response>
  <kb_entry>Knowledge base entry used</kb_entry>
  <answer>Your response</answer>
</response>
```

In that IT support example, Claude filled `<kb_entry>` with the entry's number and title, as in "1: Reset Active Directory password". The box office developer can read the same tag to find the article behind an answer.